**Worked example: reading a Claude Academy enrollment response**

A Claude Enterprise organization (without HIPAA readiness enabled) calls the Admin API to list Claude Academy enrollments, each a record of one member in one course, and receives this:

```json
{
  "data": [
    {
      "type": "academy_enrollment",
      "id": "acen_01HXYZABCDEFGH",
      "actor": {
        "type": "user_actor",
        "user_id": "user_01J3K4L5M6N7P8",
        "email_address": "sam@example.com"
      },
      "course_id": "acco_tk9do23ky8ac",
      "course_title": "Claude Code 101",
      "status": {
        "type": "completed",
        "completed_at": "2026-10-08T18:04:00Z"
      },
      "created_at": "2026-10-03T16:20:00Z",
      "updated_at": "2026-10-08T18:04:10.250000Z",
      "badge_issued_at": "2026-10-08T18:04:10Z"
    }
  ],
  "next_page": null
}
```

Two fields sit at the top level: the `data` array and `next_page`. Had `data` come back empty, no enrollments would count toward this organization.

*Who is it?* The `actor` has type `user_actor`, so it holds a `user_id` and an `email_address`. Confirm that type before touching those fields, since Anthropic can introduce other kinds of actor.

*Did Sam finish Claude Code 101?* Yes: `status.type` is `completed`, and `completed_at` gives the moment. The badge would not be a safe basis for this answer, as some courses have none and badges can be revoked or deleted.

*Did Sam get the badge?* `badge_issued_at` shows it was issued at 18:04:10, ten seconds after completion. Its SDK spellings are `BadgeIssuedAt` (C#, Go), `badgeIssuedAt()` (Java) and `badgeIssuedAt` (PHP).

*How will this record be recognized later?* The `id`, here `acen_01HXYZABCDEFGH`, stays the same when the enrollment changes.